Quora, a user-based question-and-answer platform, was the customer Anthropic featured when it announced the Message Batches API on October 8, 2024. According to Anthropic, Quora used the Batches API, which processes large groups of queries asynchronously, for summarization and highlight extraction in order to create new features for its end users.